**Q: I'm evaluating the Zoom Cobrowse SDK for a web app with canvas charts and an embedded video. What kinds of page content won't reach the agent's view?**

Both of those fall outside what gets synchronized. Synchronization is the process that mirrors the customer's page to the agent, and the `zoom-cobrowse-sdk` skill in the partner-built Zoom plugin for Claude lists six kinds of content that the Zoom Cobrowse SDK does not synchronize:

- HTML5 Canvas elements
- WebGL content
- Audio and video elements
- Shadow DOM
- PDFs rendered with Canvas
- Web Components

Your charts match the Canvas entry and your video matches the audio and video entry.